**Q: Salesforce Development plugin for Claude Code: skills, CLI or MCP first?**

Skills come first. The Salesforce Development plugin resolves capabilities in three tiers, and its marketplace listing gives the order as "skills first, then the Salesforce CLI, then Salesforce MCP." The first tier is the plugin's validated skills, such as `platform-apex-generate` for Apex authoring or `dx-org-manage` for org operations. The Salesforce CLI, the tool behind commands like `sf org login web`, is the second tier. Salesforce MCP is the third and last; the MCP servers that the plugin assists through are Salesforce-hosted.